`usage` is the set of metrics in a Claude API response that reports token consumption, and a tool use request receives it like any other API request. It includes an input token count and an output token count. Both matter for cost, because tool use (also called function calling) is priced on the total input tokens sent to the model, including those in the `tools` parameter, and on the output tokens generated. Server-side tools, which Anthropic runs, can add usage-based charges beyond those tokens.